The `url` field of a `github_repository` resource tells a Claude Managed Agents (beta) session which repository to mount. It is required, and it takes the HTTPS address shaped as `https://github.com/<owner>/<repo>` with no `.git` at the end. Any other form, an SSH URL included, produces an `invalid_request_error`. A valid resource as a Python dict:

```python
{"type": "github_repository", "url": "https://github.com/org/repo"}
```